**The `/skill-doctor` command in Claude Code**

`/skill-doctor` reports on the skills loaded in Claude Code. It shows which of them go unused and what they cost in context. The purpose is pruning: with that report, a user can decide which skills to remove. The command was added in Claude Code 2.1.261, released on September 4, 2026.

```text
/skill-doctor
```